**A `Notification` hook that runs `afplay` in Claude Code**

The `Notification` key under `hooks` in `~/.claude/settings.json` tells Claude Code what to run when Claude needs your attention. In the entry below, the hook has type `command` and calls `afplay` on `/System/Library/Sounds/Glass.aiff`, which plays a system sound on macOS. It runs alongside the built-in notification rather than replacing it.

```json
{
  "hooks": {
    "Notification": [
      {
        "hooks": [{ "type": "command", "command": "afplay /System/Library/Sounds/Glass.aiff" }]
      }
    ]
  }
}
```